**The Zoom plugin's list of most important delegate callbacks**

The Delegate Methods Reference for the Windows Video SDK, part of the Zoom plugin for Claude in the `anthropics/knowledge-work-plugins` repository, includes a table titled "Most Important Callbacks". It picks ten `IZoomVideoSDKDelegate` methods, in this order: `onSessionJoin`, `onSessionLeave`, `onError`, `onUserJoin`, `onUserLeave`, `onUserVideoStatusChanged`, `onUserAudioStatusChanged`, `onChatNewMessageNotify`, `onUserShareStatusChanged` and `onVideoCanvasSubscribeFail`. Each entry is paired with a short note on when to use it.